During code review for a board-game rules helper, a teammate notices that a new handler was appended at the bottom of the list, below the general one, and that it never runs:

```python
except anthropic.APIStatusError as e:
    print(e.status_code)
except anthropic.EnforcedSpendLimitReachedError as e:
    print(e.api_message)
```

When an SDK is used to catch Claude API errors, the narrow case has to come before the broad one. An error code identifies a more specific condition than an HTTP status, and Python's `anthropic.APIStatusError` covers error responses in general, so a broader branch placed earlier takes the error first. The fix, using the latest SDK version, is to reorder:

```python
except anthropic.EnforcedSpendLimitReachedError as e:
    print(e.api_message)
except anthropic.RateLimitError as e:
    print(e.request_id)
except anthropic.APIStatusError as e:
    print(e.status_code)
```

Any branch added later for another error code also goes above the status branches and the catch-all.